**`profiles` and `cf_*` fields in Common Room's account-research skill**

`profiles` and `cf_*` are the CRM-related properties in the Common Room plugin's `account-research` skill. The `profiles` property holds linked CRM records. The `cf_*` fields hold CRM and other custom fields, such as owner, stage and ARR, and Claude finds their IDs using objectType `CustomField`. When a user asks "Who owns this account?", the skill has Claude request `profiles` and the owner `cf_*` field.